**Q: Is there a tidy way to enter the connect token for a Docker Compose MCP tunnel (Claude Enterprise) without it echoing on my screen?**

Yes. Run this in bash or zsh from the deployment directory, and paste the token at the prompt:

```bash
(
  sudo -v && printf 'Connect token: ' && read -rs TOKEN; echo
  [ -n "$TOKEN" ] && printf %s "$TOKEN" |
    sudo install -m 0400 -o 65532 -g 65532 /dev/stdin data/connect-token &&
    sudo ls -l data/connect-token
)
```

`read -rs` keeps the prompt silent, and the `-n` test means that the file is written only when you entered something. `install` creates `data/connect-token` with mode `0400` and with `65532` as both owner and group. Check the final listing for the current time and a size greater than zero.